Every sub-feature of Claude Managed Agents inherits one HIPAA status: not eligible. Because the status spans the whole product, which is in beta on the Claude API and Claude Platform on AWS, the place where sessions run makes no difference to it. One sub-feature covered in this way is self-hosted workers, the processes that you deploy to claim queued sessions and run them, whether through the `ant` CLI or the Python, TypeScript or Go SDK.